Aiko, an event planner at an agency on the Claude Team plan, heard that Claude can edit Google files from a chat. She wants it to update a run-of-show spreadsheet, and she asks a colleague what has to happen before she can try.

The feature she heard about is the set of Google Docs, Sheets, and Slides connectors. Anthropic announced these new connectors on October 6, 2026, alongside the Claude for Google Workspace add-on, and like the add-on they were in beta. With them, a user starts in Claude, and Claude creates and edits Google files from the chat. One step comes earlier for Aiko's agency: on Team and Enterprise plans, an Owner has to enable the connectors first. Aiko should therefore ask an Owner on her agency's Team plan to turn them on before she brings the spreadsheet request to Claude.